**Q: I stare at an empty editor whenever I need a new prompt for Claude, and once I've written one I can't tell if it's any good. Help with either problem?**

A: The Claude Cookbook addresses both. For the empty editor there is Metaprompt, from March 2024, a prompt engineering tool that generates starting prompts for your task to solve the blank-page problem.

For judging quality, two recipes sit in the Evals category (evals are evaluations). "Generate synthetic test data for your prompt template", from August 2024, creates synthetic test cases to evaluate and improve a prompt template. "Building evals", from March 2024, builds evaluation systems that measure and improve Claude's performance on key metrics. Metaprompt gives you a first draft, and the other two help you test it.